The head of a design agency keeps client records in one system, project tasks in another and mockups in a third. He wonders how a role package from Anthropic lets Claude reach those systems at all.

Connectors are the answer. In the anthropics/knowledge-work-plugins repository, connectors wire Claude to the external tools that a role depends on, such as CRMs, project trackers, data warehouses and design tools. They do so via MCP servers, documented at modelcontextprotocol.io.

Each plugin keeps its tool connections in a file named `.mcp.json`, and the set varies by role. The marketing plugin, for instance, has connectors that include HubSpot, Figma and Canva, while the finance plugin's include Snowflake, Databricks and BigQuery. If the agency's tools differ from a plugin's list, he swaps connectors by editing `.mcp.json` to point at his specific tool stack.